"If the instructions are identical every round, why would round five be better than round one?" asked Priyanka, an engineering manager reviewing a tool that one of her developers wanted to try.

The tool was Ralph Loop, a plugin that re-feeds the same prompt to Claude until a task is complete, and its marketplace listing gives an answer. The loops are described as self-referential: Claude reads its own past work to inform improvements. That work remains available because file modifications and git history are preserved between iterations. According to the listing, this creates autonomous improvement cycles in which Claude can refine its work based on test failures and previous attempts. In the developer's project, a test that fails after one attempt is the kind of information that Claude can use when refining the next one.